Getting an approved email ready for Poptin means packaging its HTML and copy as a Poptin Campaign import package, a step that waits for the user's opt-in. Part of the same job is checking whether the connected Poptin MCP supports the requested draft action. In the Claude marketplace plugin Email Design & Copy - Automations.app, both tasks fall to the skill `prepare-poptin-campaign`.